The platform team at a film-production studio has one standard way of granting access to stored files and one place where access is logged. A developer adding a script-breakdown assistant on Claude Platform on AWS wants its conversation data handled the same way, without learning a second permissions system.

Enterprise Frontier Safeguards (EFS), in beta, fits this. On Claude Platform on AWS, EFS has the customer bring its own storage and store its own data, under its own access policies and audit logging. After the relevant response has been generated and the prompts and responses are written to the studio's bucket, Anthropic deletes them promptly.

The developer provides storage for Sealed Safety Data (encrypted prompts, responses, and model reasoning), Transcripts (readable copies), and Safety Correspondence. Storage and key are chosen when EFS is turned on for the workspace.